A web agency's technical lead looks after client sites that run on different software. One sits behind nginx, another behind traefik, an older one uses apache, and a newer one uses caddy. Before adopting CrowdSec across all of them with Claude's help, he wants to know whether each of these is supported.

The CrowdSec skill for Claude, from the Claude marketplace, covers the deployment of the CrowdSec components called bouncers. Its listing names seven targets for bouncer deployment: iptables, nftables, nginx, traefik, caddy, haproxy and apache. All four of the agency's web servers and proxies are on that list, along with haproxy and the two firewall options, iptables and nftables.

He asks for what he needs in plain language. The listing gives an example prompt for one of his cases: "Install CrowdSec and set up the nginx bouncer".